`updated_at` on a Claude Platform user profile is not a dependable signal that Anthropic has restricted or banned the profile, or that such an action has ended. Changes to `enforcement_status` and `enforcement_actions` don't reliably update it. To detect an enforcement change, compare the current values of those two fields with the values you saw the previous time you checked.